**Q: Will filtering on Dana's user ID pick up the cloud runs of a Cowork scheduled task she created, or only her interactive sessions?**

It picks up the scheduled runs as well. Each cloud run of a Cowork scheduled task takes place in a session with the same owner as the task. Because Dana created the task in Cowork, the Claude Compliance API reports those sessions as user-owned: `user` identifies her, while `agent_id` and `started_by_user` are both `null`.

The `user_ids[]` filter on `GET /v1/compliance/apps/sessions/remote` matches the owning user, so passing her ID, obtained from List organization users, finds them. They appear with `product_surface` set to `cowork_remote`. The endpoint is limited to Claude Enterprise organizations and needs the `read:compliance_user_data` scope.